A youth soccer coach is browsing add-ons for Claude, hoping to find something that turns the season's team snapshots into a keepsake. One listing catches his eye, but before installing anything he wants to know who built it and whether Anthropic has marked it in any way.

The listing is for Photo Album Builder, which appears in the Claude plugin marketplace at claude.com/marketplace/plugins/photo-album-builder. Its maker is MegaScenes, and the listing carries the label "Anthropic verified." So the coach has both answers: the plugin comes from MegaScenes, and it is marked as Anthropic verified.

MegaScenes also matters for where his work ends up. Photo Album Builder helps choose 2 to 14 photos from a library, exports them as one album sheet in a grid or strip layout, and saves that sheet in the user's MegaScenes account.